`allowed_roots` (TypeScript: `allowedRoots`; Go: `AllowedRoots`) lets an SDK worker's file tools write to a directory outside the working directory in a self-hosted Claude Managed Agents sandbox (beta). It is one of two ways to pick a collection point for final deliverables, and it works with an SDK worker only. The other way is a directory inside the working directory, such as `/workspace/outputs` when the working directory is `/workspace`. In both cases, write the directory's full path in the agent's system prompt.